How little can a Claude Managed Agents session request contain? It has to say which agent to run and which environment configures the container where that agent's tools execute. No title, budget, vault or resource list is needed. Those two mandatory inputs are the fields `agent` and `environment_id`, the latter a string holding the environment's ID. A Python call with nothing optional looks like this:

```python
session = client.beta.sessions.create(
    agent=AGENT_ID,
    environment_id=ENVIRONMENT_ID,
)
```